**Default page count and format for the canvas-design skill?**

One page, as a PDF or PNG. For canvas creation, the canvas-design skill in Anthropic's anthropics/skills repository tells Claude to produce one single page that is highly visual and design-forward, unless the user asks for more pages. The quality target is museum or magazine level, with the design philosophy Claude wrote earlier serving as the foundation. As a general rule, the skill also has Claude use repeating patterns and perfect shapes. If you want a multi-page result, you need to request it.